**Q: So the CI on claude-code-playground's private repo repeats the scan that staff already ran on their machines, and adds a check for secrets?**

Correct. Anthropic staff add new entries for anthropics/claude-code-playground in a private source repository, and one of their steps is to run that repository's pre-flight scan locally. CI (continuous integration, the automated checks) in the private repository then runs the same pre-flight scan, plus a secret scan, on every pull request. The local run remains a listed step in CONTRIBUTING.md even though CI repeats it: it is the third of four steps, and it comes just before opening a pull request with the pull request template.